The "Evaluating Retrieval" run recorded for Level 3 of the Claude Cookbook's retrieval augmented generation (RAG) guide (July 2024) covered 100 questions. It advanced at roughly one question per second and made one Claude re-ranking call for each question. After every 10 items it printed running averages of precision, recall and MRR (Mean Reciprocal Rank). The recording used Claude 3 Haiku for generation and Claude 3.5 Sonnet as judge, so values will differ on current models. A progress line looked like this:

```text
Processed 20/100 items. Current Avg Precision: 0.4333, Avg Recall: 0.7250, Avg MRR: 0.9667
```